**Code review: a scheduled export of Anthropic access events**

This pull request adds a job that copies Access Transparency events from the Compliance API Activity Feed into a SIEM. Access Transparency is the Claude Platform feature that records views of covered content by Anthropic personnel.

```bash
# Runs hourly; the SIEM rule only considers events from the past hour
curl --fail-with-body -sS -G \
  "https://api.anthropic.com/v1/compliance/activities" \
  --data-urlencode "activity_types[]=anthropic_access" \
  --data-urlencode "limit=50" \
  -H "x-api-key: $ANTHROPIC_COMPLIANCE_ACCESS_KEY" \
  -H "anthropic-version: 2026-10-21"
```

**Comment 1: the one-hour window drops events.** Delivery can take up to 2 business days after the access, so this feed is not a real-time channel. Widen the lookback for both the export and the alert rule to match. When polling by `created_at` window, overlap consecutive windows by at least 2 business days.

**Comment 2: preservation is missing.** The filter returns only human views. Add a second request with `activity_types[]=cmek_preserve`. That event is written when Anthropic preserves content, whether a human reviewer or an automated safety pipeline started the preservation, and it is the only Access Transparency event that automated processing can initiate. Its fields match those of `anthropic_access`, so one parser handles both.

**Comment 3: keep `resource_details.id`.** The draft field mapping discards it. For an `anthropic_access` event, this value is the `msg_...` message ID, identical to the `id` that the Messages API returns in every response body. Nothing in the mapping replaces it as the pointer to the request that was viewed.

**Comment 4: the ID needs something to match.** Our application does not store response IDs yet. Write each Messages API response's `id` to our logs next to the application, end user, or conversation that produced it. The SIEM can then join `resource_details.id` against those rows and name the exact request.